**Selected** is the narrowest **Workspaces** choice for a Claude API telemetry destination (an OTLP endpoint that receives spans): it covers only the workspaces you pick. The other two choices extend to workspaces created later. **All** includes every workspace in the organization, the Default Workspace among them, and **All except** does the same minus the workspaces you pick. For both **Selected** and **All except**, a search box appears under the options, and that is where you choose the workspaces.